Midway through the afternoon, Nadia adjusted her team's settings file while the server that uses it was still running. The next session failed to start.

Her server runs with `claude remote-control --settings`, the Claude Code command that starts Remote Control with a settings file. When that file changes after startup, sessions won't start from it as it is now, and the terminal shows:

```text
Session failed: Error: The settings file /path/to/settings.json has changed since Remote Control started, so this session did not start. Restart `claude remote-control` to use it as it is now.
```

If Nadia wants her edit to apply, she stops `claude remote-control` and runs the same command again. If she wants the settings Remote Control started with, she puts the file's contents back as they were, then runs the command again if `claude remote-control` has exited.